**What differs and what stays the same between the two thinking stream modes**

A streamed `thinking` block from the Claude Messages API always produces `thinking_delta` events and always finishes with a `signature_delta`, whose `signature` the client keeps together with the block. The text is what varies. In one mode the `thinking` field holds a summary of the thinking. In the other it is an empty string in every event, with at least one such event per block. The summary mode is `display: "summarized"`, and the empty mode is `display: "omitted"`.